**Premium-to-Standard move on a Claude Team plan**

A move from a Premium seat to a Standard seat leaves a Claude Team plan member with lower usage limits. The change takes effect at the plan's next renewal, and for annual plans that is the annual renewal date. No prorated refund is issued at the time the change is submitted.